# Worked example: two help-desk tickets about Claude for PowerPoint on Amazon Bedrock

A company deploys Claude for PowerPoint, one of the Claude for M365 add-ins, over the Bedrock direct connection path. The admin has configured a product-catalog MCP (Model Context Protocol) server as a connector. Two tickets arrive on the same morning.

**Ticket 1: "The catalog connector says Connection failed."**

That status tells the technician only that the add-in couldn't use the MCP server from this user's machine. She asks him to select the + button at the bottom of the chat pane, choose Connectors, and read out the text beneath the connector marked "Connection failed". He reports "timed out".

One possible meaning of "timed out" is that the server took longer than 15 seconds to answer. The technician measures the catalog server and finds that it responds in about 20 seconds, past that limit, so the ticket goes to the team that runs the server. Had it answered quickly, she would have looked at a blocked host, missing CORS headers, and an `http` address, which can produce the same kind of error.

**Ticket 2: "I can't find icon search, and dictation is missing."**

Nothing is broken here. When the add-ins run through a third-party platform (Amazon Bedrock, Google Cloud Vertex AI, Microsoft Foundry, or an LLM gateway), icon search in PowerPoint, dictation, and working across apps aren't offered, and the only connectors are the MCP servers that the admin configures. The technician tells the user to ask the admin about signing in with a Claude account if she needs those features.